**Q: I'm new to the Claude API and building a small research helper. If I turn on both web search and web fetch and send "Find recent articles about quantum computing and analyze the most relevant one in detail", what actually happens?**

Take a Messages API request to `claude-opus-5-6` that lists `web_search_20250305` and `web_fetch_20250910`, with citations enabled on the fetch tool. The work runs in four steps:

1. Claude calls web search to find articles on the topic.
2. It picks the results that look most promising.
3. It calls web fetch, the tool that retrieves complete webpages and PDFs, to get the full content of those picks.
4. It writes a detailed analysis that includes citations.

One request covers the whole sequence, so you do not need to send the search and the analysis as separate prompts.